**Does Claude Code collect different data after it drops a developer's telemetry variables?**

The telemetry that Claude Code gathers stays the same when it discards a developer's OpenTelemetry endpoint, protocol or credential variables at startup. Only the place where that telemetry is delivered changes. The behavior in question is the removal, on v2.1.217 and later, of developer-set variables that conflict with `OTEL_EXPORTER_OTLP_*` values an administrator put in managed settings. A debug log warning accompanies it. For sessions whose collector comes from the Enterprise Admin Console, these removal rules aren't the ones to follow.